**Q: Can Claude email the "what to expect" note to my prospect for me, or do I send it myself?**

Either works, because the email step is optional. Step 6 of the prospect-intake skill in Anthropic's Claude for Financial Advisors plugin says that, if email is connected, Claude offers to send the compliance-reviewed What-to-Expect Memo. It drafts the message and shows you the full draft, both subject and body, before anything goes out. Claude sends only after you explicitly approve. It is told never to send automatically and never to send the pre-compliance draft.

If email isn't connected, or you would rather send the memo yourself, Claude hands back the compliance redraft, `what-to-expect-compliance-redraft.md`.